At a small accounting-software company, Elena scripts Managed Agents sessions for a bookkeeping helper. Her wish list has three lines: control the effort of the agent's model, start a session with its first events already supplied and receive thread updates in increments. She is on version 1.18.0 of Anthropic's command-line tool.

The next release of the `ant` CLI covers the list. Version 1.19.0, dated 2026-07-22, added API support for Managed Agents model effort, initial session events and threads delta streaming. Threads delta streaming should not be confused with event delta streaming, which the `ant` CLI had added earlier, in 1.14.0 (2026-06-30). Having that older support does not mean that a build includes the threads version. Elena should update from 1.18.0 to `ant` CLI 1.19.0 or later before she writes these three items into her scripts.